**One end user, one vault: the Alice example**

To keep a single person's MCP credentials together, a Java application on Claude Managed Agents (beta) can give that person a vault, as Anthropic's example does for Alice. Her name becomes the vault's display name, and her Slack credential is labeled with `.displayName("Alice's Slack")` on `CredentialCreateParams.builder()`. Her ID in the application, `usr_abc123`, is recorded as the metadata entry `external_user_id`.

```java
var vault = client.beta().vaults().create(VaultCreateParams.builder()
    .displayName("Alice")
    .metadata(VaultCreateParams.Metadata.builder()
        .putAdditionalProperty("external_user_id", JsonValue.from("usr_abc123"))
        .build())
    .build());
```